**Q: Any walkthroughs for using Claude in finance work? Excel models, FactSet, that kind of thing.**

Yes, the finance tutorials on Claude.com cover both. Anthropic's guide to Claude for the financial industry describes them as step-by-step guides and lists four topics: financial analysis workflows, research using PitchBook and FactSet, installing the financial services plugins, and Excel-based modeling. The guide adds "and more" to that list, so the tutorials go beyond those four subjects. For your two interests, the Excel-based modeling tutorials and the material on using PitchBook and FactSet for research are the relevant ones. If you also want the financial services plugins set up, the same collection of tutorials covers installing them.